**We have both Claude Platform and Claude Enterprise. Do the CMEK prerequisites differ between them for a Google Cloud KMS key?**

They do, in both the role and the preparation for customer-managed encryption keys (CMEK).

On Claude Platform, you must be an Organization Admin, and you need a workspace that retains data. A new workspace is the ideal choice, because data that already exists stays under Anthropic's key.

On Claude Enterprise, the setup takes an Owner or Primary Owner. That person should know beforehand which features turn off or change with CMEK.